A maintainer on the Model Context Protocol (MCP) project is thinking about helping to run a specification release. He worries about being put in charge with no experience and asks whether there is a way to work alongside someone first.

The release manager roles are built that way. Under SEP-3398, the MCP process proposal accepted on 2026-10-14, two people coordinate each release cycle: a primary release manager and a secondary release manager. The secondary becomes the primary for the following release. The primary is accountable for matters such as the release calendar, review scheduling, and publication, while the secondary takes part in that work and learns the release procedures. If he nominates himself and the Core Maintainers select him as secondary, he takes on two cycles, one in the supporting role and the next as primary.